**The eval as tiebreaker**

The eval, a test run on the application's own workload, settles disagreements in Claude API latency work. A Claude documentation page may offer general advice that points one way while a specific latency method points another. The approach is to state that the two differ and then let the eval's result determine which to follow.